A brief, a pulse, a hiring output and a customer-facing draft never show an individual's rate, hours, gross, net or deductions in Anthropic's small-business plugin. Those figures belong only in payroll and tax outputs: the skills `payroll-prep`, `plan-payroll` and `tax-season-organizer`, and the journal lines of `month-end-prep`. The plugin calls this category per-person pay and restricts it in `small-business/shared/personal-data.md`, its shared personal-data file.